Kenji inherited a customer-support bot written in C# that talks to Claude through Vertex AI. Its dependency on the Anthropic C# SDK's Anthropic.Vertex package is pinned at 0.7.0, and an automated pull request proposes moving it to a 1.x release. He is tempted to merge it along with the week's routine bumps.

That upgrade crosses a release that deserves its own review. Version 1.0.0 of Anthropic.Vertex, released on 2026-10-21, added support for the new API version 2026-10-21, and this was marked as a breaking change, meaning that code written for earlier releases may need adjusting. The 1.0.0 release is also the one Kenji needs if he wants the bot to work with API version 2026-10-21. He should move the bump into a separate change and run the bot's tests before merging it.